**A Pagespool plugin under Marketing and Websites**

Someone browsing the Claude marketplace for plugins in the Marketing category or the Websites category can find an entry from the developer Pagespool that belongs to both. The entry concerns search engine optimization (SEO) for websites. Its name is Website SEO Audit, and the address of its page is claude.com/marketplace/plugins/website-seo-audit.